To explain what changed in a new Plugin version, so that the explanation appears in the version history in claude.ai, attach text of at most 5,000 characters to the upload. The stored version then returns it unchanged:

```json
"release_notes": "Adds a review checklist for database migrations."
```

An upload without such text is allowed, and the returned value is then null. The text is sent in the `release_notes` form field of Create Plugin Version, in the Claude Plugins API for Claude Enterprise organizations.